Matching requests do not guarantee a cache read on the Claude Messages API, because an entry has to exist first. It can be missing when it has expired or when the prompt does not reach the minimum cacheable length. A developer recognizes this situation from two response values on a turn that passed a real `previous_message_id`: few or no tokens in `usage.cache_read_input_tokens`, and `null` in `diagnostics`, the field where cache diagnostics would otherwise describe how the request diverged from the earlier one.